The model name shows up all over Greta's library catalog assistant: as a typed constant in the code that sends requests, in a file listing model options, and as plain text in test fixtures. She started a spreadsheet to decide which mentions to change.

`/claude-api migrate`, a subcommand of the `claude-api` Agent Skill bundled with Claude Code, does that sorting as part of moving code to a newer Claude model. Before it edits a file, it classifies that file as a caller, a model definer, or an opaque string reference.

Its model ID swaps also include typed SDK constants, which a search for the plain ID text could miss:

```text
Model.CLAUDE_OPUS_4_8  →  Model.CLAUDE_OPUS_5_5
```

The swaps work across all the languages that the skill supports: Python, TypeScript, C#, Go, Java, PHP, Ruby and cURL.